`read:spend_limits` and `write:spend_limits` are the Spend Limits API scopes on an Enterprise Admin API key. With `read:spend_limits`, a key reads the spend limit that applies to each member and reads members' increase requests. With `write:spend_limits`, a key sets or clears per-user spend limits and approves or denies those increase requests.